**The opt-in consent step removed on May 27, 2026**

One of Claude Code's modes previously required users to give opt-in consent. That requirement was dropped in the release dated May 27, 2026, numbered 2.1.152, so the consent step was no longer needed from that version on. The mode affected by the change was auto mode.